A junior administrator at an architecture practice mapped the firm's gateway alias by typing `sonnet` as the model behind it. Designers still can't adjust how much the model thinks. She exports a diagnostic report from **Help > Troubleshooting > Generate Diagnostic Report**, opens `managed-config.txt` in the `.zip` file, and finds this under `Parse errors`:

```
behavesAs dropped: not an accepted value
```

In Claude Desktop on third-party (3P), that message means the `behavesAs` value isn't a model ID. The field, which gives an unrecognized ID the controls of the Claude model behind it, needs a full ID such as `claude-sonnet-5`. A family name such as `sonnet` doesn't qualify. Her corrected entry looks like this:

```json
{
  "inferenceModels": [
    { "name": "acme-claude-sonnet", "behavesAs": "claude-sonnet-5" }
  ]
}
```